**Q: Our people are already signed in to Windows with their work accounts. Can Claude Desktop just use that account for Microsoft 365 and skip asking them to choose?**

Yes, on Windows. In Claude Desktop on 3P (third-party deployments), set `microsoftAuthDefaultAccount` (version 2.26454.0 and later) to `enabled`, and connecting Microsoft 365 uses the work account already signed in to Windows. The default, `disabled`, shows the account picker.

```json
{"microsoftAuthDefaultAccount": "enabled"}
```

Two conditions must both hold. First, `microsoftAuthBroker`, the key that controls use of the OS identity broker, must not be `disabled`. Second, the `tenantId` of the `microsoft365` entry in `managedMcpServers` must be a tenant GUID, not `common`, `organizations` or `consumers`. The picker still appears in some cases, such as a failed silent sign-in.